Claude for Outlook comes with four best practices for safe and effective use. First, review drafted replies and invites before sending, paying special attention to recipient lists. Second, for high-stakes conversations, verify thread summaries against the emails that the summary cites. Third, apply appropriate Microsoft 365 permissions and Conditional Access policies for the add-in. Fourth, maintain human oversight for anything leaving the organization.